# Design note: warehouse tables for claude.ai project cost

**Scope.** A loader copies monthly cost by claude.ai project from the Usage and Cost Analytics API into a warehouse. Grouping by project is in beta, for Claude Enterprise organizations with access to project tags.

**Decision 1: append snapshots and never overwrite.** A past month's total for a project or project tag value can change, even if its rows add up, and no fixed date declares the month final. Each load is therefore stored with the date it was fetched. The loader requests earlier months again and compares the new rows with the saved ones.

**Decision 2: a separate names table.** Names come from two Claude Enterprise Analytics API endpoints, Get Chat Project Usage and Get Project Usage. The table's key is `project_id` and its label is `project_name`. Queries left-join from the cost row's `claude_project_id` to `project_id`, and the label column is nullable, since either endpoint can leave a project unnamed.

**Decision 3: date window and paging for names.** The `ending_date` parameter is exclusive, so November 2026 is `starting_date=2026-11-01` with `ending_date=2026-12-01`. Both endpoints are paged. A raw HTTP loader resends the request with `page` set to `next_page` until `next_page` is `null`, and the SDK or `ant` CLI can do that automatically.

**Decision 4: columns use API names.** Loaders in different languages map their SDK fields to one schema:

| API field | Java | PHP | C#, Go |
| --- | --- | --- | --- |
| `claude_project_id` | `claudeProjectId` | `claudeProjectID` | `ClaudeProjectID` |
| `project_id` | `projectId` | `projectID` | `ProjectID` |
| `project_name` | `projectName` | `projectName` | `ProjectName` |
| `time_bucket_width` | `timeBucketWidth` | `timeBucketWidth` | `TimeBucketWidth` |

C# and Go also expose `amount`, `usage` and `cost` as `Amount`, `Usage` and `Cost`.